Bicycle-repair diagnoses from a Claude API assistant fell short of the required score at low effort, so the developer moved the same model to medium. The score still missed, and the logs show each case using the same number of thinking tokens as before. A run at high effort is next on his list.

He should cancel it. Picture the search as a grid with one row per model tier and effort rising to the right. When a step right leaves realized thinking tokens unchanged, the effort dial is dead for that model family. Cells further along the row are the same cell at a higher price, so the row counts as exhausted and the remaining eval budget goes elsewhere in the grid. The verdict covers only that family, because effort curves are specific to each one.